A DevOps engineer named Jonas has a shell script that checks API files, and he runs it by hand whenever Claude Code finishes a change. He often forgets, and he wants it to run after every edit.

A Claude Code hook does that: a command run on each matching action. Jonas registers it in `.claude/settings.json` under `PostToolUse`, with a matcher for edits and writes:

```json
{
  "hooks": {
    "PostToolUse": [
      {
        "matcher": "Edit|Write",
        "hooks": [
          { "type": "command",
            "command": "${CLAUDE_PROJECT_DIR}/.claude/hooks/api-policy.sh",
            "args": [] }
        ]
      }
    ]
  }
}
```

The empty `args` list makes Claude Code run the script directly instead of through a shell. He saves the script as `.claude/hooks/api-policy.sh` and makes it executable with `chmod +x`. Two limits apply: a hook that runs after an edit cannot undo it, and an `Edit|Write` hook does not fire when a shell command rewrites the file.